**Pointing the GitHub connector at GitHub Enterprise Server**

An organization that runs GitHub Enterprise Server has to tell Claude Desktop on 3P (third-party) where its instance is. The instance's base URL goes in the `host` field of the GitHub entry in `managedMcpServers`. If that address carries a port number, the entry needs a `clientId` as well. Organizations that use github.com put nothing in `host`.

```json
{
  "name": "github",
  "server": "github",
  "host": "https://github.example.com:8443",
  "clientId": "<client-id>"
}
```